**Someone told me Pacific Community Ventures has verified AIKKA's accuracy in pretty much any language. True?**

Not quite. AIKKA, the voice survey tool built by Pacific Community Ventures (PCV), lets clients speak their answers in their native language, and the Claude case study says its underlying technology supports a broad range of languages. Support and confirmed accuracy are different claims, though. At the time of the case study, PCV's testing had confirmed accuracy specifically in four languages: English, Spanish, Hindi and Punjabi. The accuracy finding covers those four, and the wider range describes only what the technology supports.